After reorganizing years of photo-processing scripts, Lena accidentally left two shortcuts pointing at each other: `latest` is a symbolic link to `archive`, and `archive` links back to `latest`. When Claude Code tries a file under that path, the tool result gives this reason:

```text
where it leads on disk could not be determined (a link on the way could not be examined, or the links do not resolve)
```

Claude Code checks a path against its permission rules and must be able to confirm the location the path leads to. This refusal means it couldn't follow the path to a final location on disk, and a symlink loop like Lena's is one cause. The operation doesn't run, and Claude receives the explanation as the tool result. In her case the looping links are what need correcting. This particular refusal didn't appear before Claude Code v2.1.280.